A language-tutoring team is about to rewrite the system prompt of its Claude-based conversation partner. The last rewrite set off a week of argument over whether replies had improved, with each person quoting a different chat. What the team lacks is an eval: a set of example inputs, run through the app and graded, that measures whether the app is working.

The usual time to build one is just before a change, so that it can show whether the change helped. A prompt rewrite is one typical trigger. Migrating to a new model and adding a tool are others. In the `claude-api` skill, the command `/claude-api build-eval` builds such an eval by interviewing the developer. The team runs it ahead of the rewrite, then uses the grades to judge the new prompt.